Bearer tokens are the fallback credential for Claude in Amazon Bedrock. Holding one, a program can call the `bedrock-mantle` endpoint without signing its requests with AWS credentials. In AWS's own terminology the token is an Amazon Bedrock API key. Because AWS recommends signing with temporary AWS credentials whenever that is possible, bearer tokens rank below Bedrock service roles and IAM assumed roles. Reserve them for software that is unable to sign requests.